A scheduled task in Claude Cowork runs work on a recurring timetable. You create one by asking Claude to set it up or by opening Scheduled in the sidebar. For a recurring Voice of Customer brief built with the `/synthesize-research` skill, an example request is:

```
Set up a scheduled task for every Friday at 4pm: run /synthesize-research against Product/voc-<current-quarter> plus the live Slack and Zendesk sources, and write the brief to that folder as voc-brief-<date>.md.
```